**Q: Is `compaction_control` only useful for customer support bots? I've got a large dataset to feed a Claude agent in chunks.**

It applies well beyond support. The parameter turns on SDK-based context compaction in the Claude Agent Python SDK, which replaces the conversation history with a summary after token usage crosses a configurable threshold. The Claude Cookbook tutorial from November 24, 2025 uses tickets as its demonstration, but it also lists two data-focused cases as ideal. One is iterative data processing, meaning large datasets handled in chunks or one entity at a time. The other is extended analysis sessions that cover data across many entities. Summaries lose some information, so use a custom summary prompt to preserve critical findings. With Opus 4.6, the tutorial recommends server-side compaction.